# Tome's path from slide decks to sales research: a timeline

Tome is a small software company in North America. Anthropic's customer case study on Tome traces its development through the stages below without giving calendar dates.

**Stage 1: presentation software.** Tome started as a presentation software company, offering an alternative to PowerPoint and Google Slides.

**Stage 2: generative AI features.** As generative AI emerged, Tome incorporated AI features such as automatically generating slideshows. These additions drove strong user growth.

**Stage 3: a finding about where the time goes.** Sales and marketing teams were heavy users of presentations, but Tome realized that they spent even more time gathering information for their decks than building them. Ves Stoyanov, Head of AI at Tome, explained: "As we dug deeper into their needs, we realized they spend more time researching what to include in the presentation rather than making the presentation itself." This finding moved the company from presentations toward sales enablement, meaning tools that support sales reps in their work.

**Stage 4: an AI sales assistant.** Tome uses Claude, through the Claude Platform, for an assistant that quickly synthesizes vast amounts of information and uncovers key strategic insights about target accounts, the companies that a sales team wants to win as customers.

**Stage 5: the envisioned next step.** At the time of the case study, Tome saw an opportunity to close the loop between research, strategy and execution. It envisioned starting with deep research capabilities powered by Claude and then expanding to help sales teams through the entire journey, from identifying opportunities to creating compelling presentations and understanding prospect engagement. This stage was a plan rather than a finished product.